**Who renews the access token?**

A sales-coaching app has Claude read deal notes from a remote CRM tool server protected by OAuth. The developer pasted in an access token during testing, and now that it has expired asks whether the Messages API was supposed to renew it.

With the MCP connector, the beta feature that connects the Messages API to remote Model Context Protocol servers, token handling belongs to the developer. The app gets the OAuth access token, refreshes it when needed, and passes the current value as `authorization_token` in the server's entry:

```json
{
  "mcp_servers": [
    {
      "type": "url",
      "url": "https://mcp.example.com/sse",
      "name": "crm",
      "authorization_token": "YOUR_TOKEN"
    }
  ],
  "tools": [
    {"type": "mcp_toolset", "mcp_server_name": "crm"}
  ]
}
```

Because `mcp_servers` is sent on each request, the app adds a refresh step to its own code and fills in the valid token when it builds the request.